To find out by API when a Claude API key expires, use the Admin API. The expiration itself is picked in the Claude Console at creation, as a preset, a custom duration, or Never, and checking it programmatically comes down to reading a single field, named `expires_at`:

```
expires_at
```